`anthropic.BetaManagedAgentsMCPOAuthUpdateParams` carries the replacement values when the Go SDK rotates an MCP OAuth credential in a Claude Managed Agents vault through `client.Beta.Vaults.Credentials.Update`. It takes `AccessToken` as `anthropic.String(...)`, `ExpiresAt` as `anthropic.Time(...)`, and `Refresh` as an `anthropic.BetaManagedAgentsMCPOAuthRefreshUpdateParams` whose `RefreshToken` is also an `anthropic.String(...)`. The matching create structs accept both tokens as plain strings.

```go
rotated := &anthropic.BetaManagedAgentsMCPOAuthUpdateParams{
    AccessToken: anthropic.String("xoxp-new-..."),
    ExpiresAt:   anthropic.Time(time.Date(2026, time.May, 15, 0, 0, 0, 0, time.UTC)),
    Refresh: anthropic.BetaManagedAgentsMCPOAuthRefreshUpdateParams{
        RefreshToken: anthropic.String("xoxe-1-new-..."),
    },
}
```